To turn scattered notes, Slack conversations, and rough ideas into work that agents and colleagues can pick up, a person can start by taking that material to Claude and debating it until the next steps become clear. Whatever is actionable then moves into projects and tasks in Asana's Work Graph, the model that maps Asana work and its relationships. This sequence, which structures work before any agent acts on it, is the advice given in Anthropic's September 29, 2026 article on Asana, "Agents you can coach: how Asana builds human-agent teams with Claude."